**Keeping a legal research agent on trusted sites**

A developer building a case-law assistant wrote "only use these websites" in the prompt and wants the platform to enforce the rule. Claude Managed Agents (beta header `managed-agents-2026-04-01`) offers domain lists on its built-in web tools. The `web_search` and `web_fetch` entries in the agent toolset's `configs` accept `enabled` and `permission_policy`, plus `allowed_domains`, the only hosts the tool can reach, and `blocked_domains`, hosts it cannot reach. Each entry takes one of the two lists. This Python `tools` value restricts search:

```python
tools=[{
    "type": "agent_toolset_20260401",
    "configs": [
        {"name": "web_search", "allowed_domains": ["docs.example.com"]},
    ],
}]
```

Java and PHP spell the fields `allowedDomains` and `blockedDomains`. C# and Go use `AllowedDomains` and `BlockedDomains`.